Voice mode in Claude, a spoken conversation in which you talk and Claude talks back, can help you work through a dense document. Add the document to the conversation, then ask your way through it out loud. The questions can range from what the document says, to what is missing from it, to where you would push back.